**Getting a 400 from CreateAgent after disabling `inline_agents` under subagents. Roster's empty for now. Related?**

Yes. In Claude Managed Agents (beta), an enabled `subagents` or `workflows` member of the `multiagent` field takes an optional `inline_agents` setting. Its value is `{type: "enabled"}`, the default, or `{type: "disabled"}`. Disabling it while `predefined_agents` is empty returns a 400.

Either leave `inline_agents` at its default, or add at least one agent to the list:

```json
{
  "multiagent": {
    "type": "multiagent_20261001",
    "subagents": {
      "type": "enabled",
      "predefined_agents": ["agent_abc123"],
      "inline_agents": { "type": "disabled" }
    }
  }
}
```

The same rule applies under `workflows`.